Array literals do not work for system prompt blocks in the Claude API C# SDK. When such an assignment to `System` won't convert, the fix is to build a value whose type is exactly `List<TextBlockParam>`. That concrete list is what the implicit conversion to the `MessageCreateParamsSystem` union requires for the block form.

```csharp
var systemBlocks = new List<TextBlockParam> {
    new() { Text = longSystemPrompt },
};

// In the request initializer:
// System = systemBlocks,
```